For an onboarding session, a platform team lead needs a small, checkable illustration of how the team's `claude-opus-5-5` coding agent uses up the token allowance it is given. API responses cannot provide one directly, because the countdown is visible only to the model.

The allowance comes from task budgets (beta, header `task-budgets-2026-03-13`), and Anthropic's illustrative security audit supplies the arithmetic. It uses `task_budget: {type: "tokens", total: 100000}` and a single `bash` tool. Request 1 spends 5,000 tokens on thinking and a tool call, leaving about 95,000. Request 2 spends 6,800, made up of a 2,800-token tool result and 4,000 tokens of thinking plus another tool call, leaving about 88,200. Request 3 spends 7,200, a 1,200-token result plus a 6,000-token report, leaving about 81,000.

The three steps add up to 19,000. Each subtraction includes only generated tokens and newly seen content, never the resent history.